A scientist's own feedback covers only the fields that the scientist knows. To reach further, ask Claude to review its work from the perspective of an expert in an unfamiliar field, for example with a prompt beginning "If you were a world-class expert in behavior change". The choice of which recommendations to keep stays with the scientist. Claude Academy's beta course AI Fluency for Scientists teaches the technique in lesson 15.